Section 6.1 of a device protocol from the clinical-trial-protocol skill (Anthropic's anthropics/healthcare repository) states the intended use and summarizes the Instructions for Use (IFU). The IFU summary has five parts: patient selection (indications, contraindications, warnings and precautions), pre-procedure requirements, procedure steps, post-procedure care, and device settings/parameters. Device-specific training requirements follow, covering investigator training, site staff training, certification, and proctoring if applicable.